**Q: Getting a 400 from the Claude API after I bumped the date in my `server-side-fallback-` beta string to this month. I figured a newer date gives the newest version?**

The date is part of a fixed name, so you can't choose it freely. Server-side refusal fallback (the beta `fallbacks` parameter, which re-runs a declined request on another model) recognizes exactly two values:

- `server-side-fallback-2026-06-01`, for the array form such as `fallbacks=[{"model": "claude-opus-4-8"}]`
- `server-side-fallback-2026-07-01`, for the array form and the scalar form `fallbacks: "default"`

Every other value starting with `server-side-fallback-` returns a 400 error, whether it comes from a guessed date or a typo. Put one of those two in the `betas` list of your Python `client.beta.messages.create(...)` call. The July one is accepted with either form.